**Q: In Claude Enterprise there seem to be settings for the same feature in several places. When they disagree, which one wins?**

The most restrictive one wins. Feature access in a Claude Enterprise organization follows a four-level precedence chain:

1. Platform-level overrides, where Anthropic force-enables or force-disables a feature as part of your contract.
2. The organization-level setting, which an Owner or Primary Owner toggles for everyone.
3. Custom role permissions, which decide access for members whose role is "Custom."
4. The user-level setting, where a member can disable a feature in their own settings.

When someone reports a missing feature, walk down these levels in order. The chain covers capabilities such as chat or web search; it doesn't apply to admin permissions.